**Q: We only had a budget-based guess for labor when we set up Claude for Manufacturing, so we recorded it as a placeholder. I believe quotes still get priced on that. Is that so?**

Yes. A marked placeholder that the plant recorded at onboarding, with its assumption, is a valid rate. Skills price on it, label every affected line and the cost sheet **"placeholder rate — not confirmed"**, and keep the item on the gaps list by name. A placeholder is not treated as a sensitive value, so it may appear in the readable config, the gaps list and the setup summary. Once the real value arrives, the rate becomes **confirmed** (or *set in environment*) and drops off the gaps list.